For a community radio station, a volunteer is trying an agent that drafts announcer scripts. He has a Claude Managed Agents (beta) event stream open through the `ant` CLI, and he wants only the agent's words on screen, handled one event at a time.

The interactive session loop (`ant` 2.14.1 or later, plus `jq`) reads the stream's file descriptor line by line and branches on each event's type:

```sh
exec {stream}< <(ant beta:sessions:events stream --session-id "$SID" \
  --transform '{type,text:content.#(type=="text").text,err:error.message}' --format jsonl)
# pause, send the message, then:
while IFS= read -r -u "$stream" event; do
  case $(jq -r .type <<<"$event") in
    session.status_idle|session.status_terminated) break ;;
    agent.message) jq -r '.text // empty' <<<"$event" ;;
  esac
done
```

`read -u "$stream"` takes one JSON line from the descriptor, and `jq -r .type` picks the branch. On `agent.message`, `jq -r '.text // empty'` prints the reply, and prints nothing when the event has no `text`.